**Operator credential or customer access token**

The operator service account is the non-human account that a Linked billing OAuth app (Claude Platform, beta) uses to bill linked customers, and it has two methods available:

1. It authenticates with its own credential and names the customer's user profile.
2. It works through the customer's own OAuth access token.

In the second method, the token counts as the operator service account, but its reach is narrower: it can bill only the customer that it belongs to.